**How does the Zoom Meeting SDK know a user is allowed to join a meeting, and can I just build that credential in the browser?**

It uses a JWT (JSON Web Token) signature, and you should not build it in the browser. The Meeting SDK authorization reference in the Zoom plugin, which lives at `partner-built/zoom-plugin` in Anthropic's knowledge-work-plugins GitHub repository, explains that the Zoom Meeting SDK authenticates users joining meetings with JWT signatures. Those signatures must be generated server-side, and the reason given is to protect your SDK Secret, the secret value used to sign the token. Signing in client code would expose the SDK Secret there, which the plugin's security guidelines list as something to avoid.